Cox Communications encourages its teams to reuse AI work that already exists inside the company. Eric Pace, Head of AI at Cox, told Anthropic in a Q&A published June 25, 2026: "We bring people together and say, before you build the thing, go talk to the team that already built it, and you can both use it." He offered this as part of how Cox avoids disconnected AI projects.